Every morning a technical writer opens Claude Code and picks Sonnet 5 from the `/model` menu before starting on her docs repository. The `model` setting saves that step by choosing the model for every new session:

```json
{
  "model": "claude-sonnet-5"
}
```

It takes a model alias or a full model ID and can go in any settings file. She can still change models partway through a session. Without the key, Claude Code uses her account's default model. If she sets it and a different model appears anyway, her admin may be the reason: an organization default model set to override user selection wins over `model` in user, project or local settings.